`anthropic-workspace-id` is the header that names the workspace in a List Deployment Runs request on Claude Platform on AWS. List Deployment Runs is the beta Managed Agents endpoint, `GET /v1/deployment_runs`, that returns the records of deployment runs. In curl, the header takes its value from the `ANTHROPIC_AWS_WORKSPACE_ID` environment variable and accompanies the SigV4 signing options and the `anthropic-version` and `anthropic-beta` headers.

```bash
-H "anthropic-workspace-id: $ANTHROPIC_AWS_WORKSPACE_ID"
```